**Troubleshooting entry: Claude's product descriptions all come out alike**

*What you see:* A prompt asks Claude to write catalog descriptions and includes two samples pasted directly under the instructions. Both samples describe shoes and open with a question. The outputs for lamps and backpacks open with a question too.

*Background:* Including samples of the desired output is called few-shot or multishot prompting. For current Claude models (Claude 4.6 and later models and Claude Haiku 4.5), it is among the most reliable ways to steer format, tone and structure, and a few well-crafted examples raise accuracy and consistency. The examples are therefore worth repairing.

*Check variety.* Examples that share an accidental trait can teach an unintended pattern, here the opening question. They should vary enough to prevent that, and they should cover edge cases such as a product with few details.

*Check relevance.* Each example should closely mirror the real use case. A catalog that sells lamps and backpacks is poorly mirrored by shoes alone.

*Check the count.* Best results come from 3–5 examples, so two is short.

*Check the markup.* Claude needs to distinguish examples from instructions. Put each in `<example>` tags and the group in `<examples>` tags:

```xml
<examples>
  <example>Desk lamp: A steel arm holds the light where you set it.</example>
  <example>Backpack: Three pockets keep a laptop, lunch and keys apart.</example>
  <example>Spare strap: Black nylon, one meter long.</example>
</examples>
```

*If the set is hard to judge:* Claude can help with it. Ask Claude to evaluate the examples for relevance and diversity, or to generate additional ones based on the initial set.